Claude may have just used a Bundle credential while the Claude Tag API still reports an earlier time, because the recorded usage time can lag behind the latest use. Before the first use, the value is `null` (`nil` in Ruby, `Optional.empty()` in Java, `time.Time{}` in Go). This field is `last_used_at`. Like `created_at` and `updated_at`, it is an RFC 3339 timestamp. The API is in beta and serves Claude Enterprise organizations only.